Limited availability applies to part of the model lineup of Claude in Amazon Bedrock. On the `bedrock-mantle` endpoint, two models are served and active but cannot be used without verification, so a project that depends on either one has to account for that requirement. The pair is Claude Mythos 5, with the model ID `anthropic.claude-mythos-5`, and Claude Mythos 5.1, with the model ID `anthropic.claude-mythos-5-1`.